**One call to claim and run a work item in Go?**

*I remember a helper that grabbed a single job and executed it. I'm building a webhook-triggered Go worker for a Claude Managed Agents self-hosted environment and autocomplete shows nothing like it.*

The Go SDK offers no `RunOne` convenience. Claiming and servicing are separate steps: a poller from `environments.NewWorkPoller` claims work, and for each `poller.Next()` item you call `HandleItem` on the worker.

```go
worker.HandleItem(ctx, environments.HandleItemOptions{
    WorkID:         item.ID,
    EnvironmentID:  item.EnvironmentID,
    SessionID:      item.Data.ID,
    EnvironmentKey: environmentKey,
    WorkSecret:     item.Secret,
})
```

Four of the five values come from the claimed `item`; the environment key is your own. `WorkSecret` must always be set, or sessions with memory stores fail at claim time. Do this work in a goroutine off `context.Background()` after acknowledging the webhook.